**How to Sign In to Claude for Education for the First Time**

These steps set up a university-sponsored Claude for Education account on a computer.

1. **Open claude.ai.** Any web browser works, whether on a desktop computer or a phone. Sign in with your university email address.

2. **Pick the right account.** If you already created a Claude account with that same university email, the login lets you select either your previous account or the new university-sponsored one. Choose the sponsored account to use Claude for Education.

3. **Bring over old conversations if you need them.** Data can't be migrated from one account to the other. The workaround is manual: export the data from your existing account, then upload the conversation data, which is in JSON format, to the new account.

4. **Install the desktop app if you want one.** Go to the Claude downloads page, download Claude for Desktop and follow the installation instructions. A Mac needs macOS 11 (Big Sur) or higher, and a PC needs Windows 10 or higher. After installation, start the app from the Applications folder on a Mac or from the Start menu on Windows.

**If single sign-on fails.** Single sign-on (SSO) settings for the account are managed by its Primary Owner or Owner. Take any SSO or login problem to your university's dedicated support channel.